The `initial_events` parameter of the session create request lets Claude Managed Agents (beta) combine two steps. Passing a single `user.define_outcome` event in it creates the session and starts work toward the outcome, the target result and its grading rubric, in one call. SDK spelling varies: Java and PHP use `initialEvents`, and C# and Go use `InitialEvents`.